Cutover timing is up to the team when it moves from an existing Anthropic organization to Claude Models on Google Cloud (Anthropic managed). The old and new organizations are independent, and both can serve traffic in parallel, which allows workloads to move gradually. Billing for the existing organization continues as it is today. One check comes before production traffic shifts: review the rate limits for Claude Models on Google Cloud (Anthropic managed).